On Friday a mobile developer ran a long refactor in Claude Code with scripted tool calls switched on from his shell. On Monday he opens a fresh terminal, types `claude --continue`, and Claude Code refuses to pick the session up.

Friday's session used Code Mode, the experimental feature in which Claude writes JavaScript that makes several tool calls in one step. Such a session resumes only with Code Mode on, so `CLAUDE_CODE_EXPERIMENTAL_CODE_MODE` must still be `1` when he runs `claude --continue` or `claude --resume`. On macOS, Linux or WSL:

```bash
CLAUDE_CODE_EXPERIMENTAL_CODE_MODE=1 claude --continue
```

The variable doesn't convert older work. A session that he started without Code Mode resumes without Code Mode, even when the variable is set.